**Q: Doesn't a Claude Code session always come back in whatever permission mode I left it in? I get different results on different days.**

No. The starting permission mode of a resumed session depends on the route you take back into it, and Claude Code has separate rules for five routes:

* The terminal, such as `claude --continue` or `claude --resume <session-id>` without `-p`
* A non-interactive run with `claude -p --resume` or `claude -p --continue`
* The VS Code extension's chat panel
* The session picker at launch
* `/resume` from inside an active session

All of those rules cover the case where Claude Code loads the conversation from its saved transcript. Opening a background session that is still running is different: that session simply stays in the permission mode it is currently in.